**Q: A Claude tool for Microsoft 365 fails with a permission error, so I opened the M365 MCP Server for Claude app in Entra. I expected its Permissions page to flag what's missing, but everything there looks granted. Is the error wrong?**

The error can still be correct. In the Entra admin center, the **Permissions** page for **M365 MCP Server for Claude**, one of the Microsoft 365 connector's two apps, lists only the permissions your tenant has already approved. A permission you're missing doesn't show up there at all. To find which tools lack permissions, an Owner on a Team or Enterprise plan can select **Test permissions** in Claude. A Global Administrator can also select **Grant admin consent** on that page, which approves every permission the connector requests.